The `zoom-meeting-sdk-windows` skill in the partner-built Zoom plugin for Claude gives five reasons for choosing a native Visual Studio `.sln` + `.vcxproj` project over CMake when using the Zoom Meeting SDK for Windows. The format is more standard and familiar for Windows C++ developers. Double-clicking the `.sln` opens it in Visual Studio immediately. Include directories, library directories and preprocessor defines are easier to see and edit in the Property Pages UI. No extra CMake tooling or configuration step is required. The project is also easier for developers to understand and maintain.